Marta builds a chat front end for a publishing team on the TypeScript Agent SDK. Editors often type several requests while Claude Code is busy, and she keeps her own counter to show "2 requests waiting". The counter drifts.

The result message, `SDKResultMessage`, has a `queued_turn_count` field for this, available in Agent SDK v0.3.242 or later. It is the number of messages her application sent with `origin: { kind: "human" }` that were still waiting in the command queue when Claude Code produced the result. To have editors' requests counted, she sends them with that `origin`.

She should not treat `0` as proof that the session is finished. Claude Code doesn't count messages sent without that `origin`, and it doesn't count task notifications, so another turn can still follow a result that reports `0`.